**Getting a traceable quarterly review from Claude**

Sellers who want a deck their manager can trace should ask Claude to print the report and its pull date in each footer, end with assumptions, and flag missing figures or forecast-category changes on the affected slide. The message also states who will see the deck and at which meeting, its shape (say, nine editable slides, no more than one chart each, point-stating titles), and its inputs: Salesforce closed-won, closed-lost and open-pipeline reports, with the stage definitions and previous quarter's deck. Sent inside a Claude project storing those files, this message is a territory review deck request.